**`--verbose` and `--version` in the Claude Code CLI**

`--verbose` turns on verbose logging in Claude Code and shows the full turn-by-turn output. For that session, it overrides the `viewMode` setting.

```bash
claude --verbose
```

`--version` does something unrelated: it prints the version number. The short form `-v` belongs to `--version`, not to `--verbose`.

```bash
claude -v
```